**Q: I'm modeling a brand-new startup with the 3-statement-model skill from anthropics/financial-services. I can seed an assumed opening tax-loss balance, can't I?**

Not under the default formulas. The net operating loss (NOL) carryforward schedule in the skill's formula reference, part of Anthropic's model-builder plugin, has a starting balance rule: for a new business or first modeled period, the beginning NOL balance is 0. NOL can increase only through realized losses, meaning periods when pre-tax income (EBT) is below zero, and it "cannot be created from thin air or assumed."

```
Beginning NOL Balance (Year 1 / Formation = 0)
+ NOL Generated (if EBT < 0, then ABS(EBT), else 0)
- NOL Utilized (limited by taxable income and utilization cap)
= Ending NOL Balance
```

The amount generated in a loss year is the absolute value of EBT.